While tracing a missing report, a developer at a bike-share operator finds two identifiers in the logs of the nightly rebalancing agent. One starts with `depl_` and the other with `drun_`, and it isn't obvious which one names the job.

The prefix settles it in Claude Managed Agents (beta). A `depl_` ID belongs to a scheduled deployment, the object that runs an agent on a recurring cron schedule. A `drun_` ID belongs to a deployment run record, and one such record is written for each trigger attempt, whether scheduled or manual. One nightly job therefore has a single `depl_` ID and collects a new `drun_` ID at every attempt.

Each ID fits different paths:

```
POST /v1/deployments/{deployment_id}/pause      (depl_ ID)
GET  /v1/deployment_runs/{deployment_run_id}    (drun_ ID)
```

Both requests need the `anthropic-beta: managed-agents-2026-04-01` header.